**Avoiding irreversible actions for a call that has been closed**

Your tool code keeps executing after the Claude Managed Agents server closes its call, which can happen in sessions with async tools. Look for an existing result ahead of every step that can't be undone, and never begin a call that has one. Order can surprise you: for subagent calls, the primary thread's stream usually gets a copy of the closing result, sometimes before the call itself appears. On a self-hosted worker, the close can't be trusted to prevent the action, since the call may run anyway. Calls on terminated threads should be dropped as well; `session.thread_status_terminated` is the event to track for that.